For all new Model Context Protocol (MCP) servers, Streamable HTTP transport is recommended over Server-Sent Events (SSE). That recommendation comes from a document typed as a Deprecation and carrying the status "Draft - needs comms review", so it is a draft awaiting communications review. The document is titled "Streamable HTTP recommended for new MCP servers" and is stored in the anthropics/claude-ai-mcp repository on GitHub under the path `drafts/announcement-sse-deprecation.md`.